**Requests billed to our own linked organization worked during development, then broke when the app's status changed. Bug?** *Anthropic has us limited to billing customers.*

This is expected. An organization limited to billing customers must bill every Claude model request to a linked user profile through Linked billing, a beta feature of Claude Platform OAuth. Billing a profile that is linked to the organization that owns the OAuth app is allowed only while the app's status is **Testing**.

With any other status, the Claude API refuses those requests with `linked_billing_required`. Paying for them yourself isn't available under this limit either. For questions about the limit, contact Anthropic support, or your Anthropic account team if you have one.